**Q: After my AI phone agent finishes a call, what can Claude actually show me about it using ThunderPhone?**

The ThunderPhone connector lets Claude review a call's status, its transcript, its grade and a link to its recording, and it can produce exports. The call-review tools it lists are `get_call`, `get_call_transcript`, `get_call_grade`, `get_call_audio_url` and `export_calls`. In practice you could ask Claude to show the transcript and grade of a particular call, or to fetch the recording link so you can listen yourself. All of this draws on your ThunderPhone workspace, which the connector opens to Claude. ThunderPhone is a voice AI platform whose agents answer and place real phone calls.